**Theme Examples (Claude marketplace plugin)**

Theme Examples is a plugin in the Claude marketplace that changes what appears behind the chat in the Claude desktop app. It supplies thirty-eight animated backdrops, and it pairs them with frosted-glass panels. The plugin is offered as an example: its marketplace listing describes it as "An example plugin to read, copy and change," so it is meant to be studied and adapted as well as used.